**Q: My deploy script treats 201 as success when it registers an OIDC provider with the Claude API. Is that the right status, and how do I pick out the new issuer's ID?**

Check for 200 instead. A successful Create Federation Issuer call (`POST /v1/organizations/federation_issuers`) returns HTTP 200 with an object describing the registered identity provider. Its `type` is `"federation_issuer"`, and its `id` is the tagged ID of the federation issuer. These two fields from the example response show the shape:

```json
{
  "id": "fdis_01SDCCSbTxrXDpWc1phhtcfK",
  "type": "federation_issuer"
}
```

That example ID, `fdis_01SDCCSbTxrXDpWc1phhtcfK`, begins with `fdis_`. The `id` is a different field from `name`, which is the slug that the admin chooses, such as `github-actions`.